A garden-design assistant looks up plant hardiness with a tool, answers, and waits for the homeowner's follow-up. Its developer is choosing between Claude Haiku 4.5 and Claude Haiku 5.5 and wonders whether the reasoning behind the finished lookup still occupies space afterward.

It depends on the model. Once a tool use cycle is complete and a new `user` turn arrives, the cycle's thinking block no longer has to stay in context. On models that strip previous thinking blocks, such as Claude Haiku 4.5, the Claude API drops it automatically when the app passes it back. On models that keep previous thinking blocks, such as Claude Haiku 5.5, it stays and counts toward the context window unless the developer removes it with thinking block clearing, a context editing strategy for managing thinking blocks from earlier turns.